Before a prior authorization case moves on to the decision phase, the payer professional looks over the AI recommendation and the evidence behind it. The consolidated assessment and recommendation that trigger this review are written to `waypoints/assessment.json`. The file is the output of Intake & Assessment, the first of two subskills in the Prior Authorization Review Skill that Anthropic ships in its Claude for Healthcare plugin.